**Q: Which urgent or at-risk situations should show up first when I open a weekly brief from the Common Room plugin?**

The weekly-prep-brief skill's briefing guide keeps a list called Week Overview Priorities, the situations Claude is told to flag prominently at the top of the brief. On the risk side, it names a trial expiring within 7 days, a renewal due within 30 days, and detected churn risk signals, meaning signs that a customer may leave. Support problems are on the list as well: open critical support tickets and unresolved escalations. The two time windows differ, with 7 days applying to trials and 30 days applying to renewals.